**Q: What does `/demand-intake` do in the litigation-legal plugin?**

It collects the background for a demand letter before any drafting begins. The demand-intake skill is part of the litigation-legal plugin in Anthropic's claude-for-legal GitHub repository, and it gathers the parties, the facts, the basis for the demand, leverage, BATNA (a party's best alternative if no agreement is reached) and privilege filters. It writes all of this to a structured file called `intake.md`. A separate skill in the same plugin, demand-draft, reads that file to produce the letter. The intake skill therefore handles the questioning and the record, and the drafting happens downstream.